Staff at a publishing house keep asking for new connectors in Claude Enterprise, and the helpdesk developer wants those requests to show up in the team's ticket queue, with approve and deny buttons.

The Connectors API, in beta, supports that workflow. It needs an Enterprise Admin API key with the right scopes, the named permissions a key holds. `read:connectors` reads the organization's connectors, what each custom role allows on them, members' connector requests, and blocks. That gives the queue its tickets and gives reviewers context for a decision.

The write scope doesn't mirror the read scope's name. It is `write:connector_requests`, and it approves and denies connector requests and sets and removes blocks. The buttons rely on this scope, while the queue display relies on the read scope, so the helpdesk integration's key should hold both `read:connectors` and `write:connector_requests`.